After an hour of writing, a partnerships manager has a four-paragraph introduction to a prospect that covers company history, three case studies and two meeting options. She wonders how much of it should survive. The formats guide of the compose-outreach skill, in the Common Room plugin from Anthropic's knowledge-work-plugins repository, limits an outreach email to 3-5 sentences in total, with no paragraphs. Those few sentences have to hold an opening that acknowledges the specific signal (the activity she noticed), a Value Bridge of 1-2 sentences tying that signal to something she can help with, and one ask for a next step. The guide also lists multi-paragraph messages with multiple asks among the things to avoid on every channel, so one of her two meeting options goes as well.